**A deleted session isn't showing up in my dispatcher log search**

*Prepping an upgrade of self-hosted Claude Managed Agents from 0.16.0 on Kubernetes. I'm listing sessions whose `/workspace` volumes might get deleted, and one I expected is absent.*

Check timing and namespace. The dispatcher, which manages an environment's sandboxes, writes the relevant lines every 5 minutes, so wait and run the search again. The search also covers one environment at a time: repeat it for each environment, with that environment's namespace in place of `cma`.

```bash
kubectl -n cma logs deployment/cma-dispatcher --since=6m \
  | grep "could not check the claim's session" | grep "403 Forbidden"
```

In each matching line, the session is named after `session_id`. Run this, and copy any files that you want to keep, while the old release is still running. It applies to upgrades from 0.16.0 or earlier.